Since Claude in Amazon Bedrock charges usage to your AWS bill, confirm that your terminal is signed in to the account and role your admin named. You're looking for two values: the account ID under `Account` and the role's full AWS name under `Arn`. A mismatch in either one is fixed by rerunning `aws configure sso` and selecting the correct account and role. The AWS CLI command that displays both values is:

```bash
aws sts get-caller-identity
```